**Q: I'm building my first control matrix and need to label the controls that people carry out themselves. What counts?**

Those are manual controls. The audit-support skill in Anthropic's finance plugin, which supports SOX 404 compliance, defines them as controls performed by people using judgment, typically involving review and approval. Its examples are management review of financial statements and key metrics, supervisory approval of journal entries above a threshold, and three-way match verification, which compares the PO (purchase order), receipt and invoice. It also names account reconciliation preparation and review, physical inventory observation and count, vendor master data change approval and customer credit approval.